**Q: I'm drafting a consent form and keep worrying I'll leave something out. What does Anthropic's clinical-trial-protocol skill say has to be covered?**

The clinical-trial-protocol skill in the anthropics/healthcare GitHub repository lists twelve key elements of informed consent under 21 CFR 50.25:

- Research purpose
- Duration
- Procedures
- Experimental nature
- Risks and discomforts
- Benefits
- Alternatives
- Confidentiality
- Compensation, if applicable
- Voluntary participation
- Withdrawal rights
- Contact information

Compensation is the only element that the skill marks as conditional. The list is part of protocol Section 10.1, Informed Consent Process. The skill's README cautions that generated protocols do not substitute for legal review.